**Q: My Claude-based assistant finds the right specification through search, but the detail users need sits deep in the document and never shows up in the snippet. How do I get it to quote the real passage?**

Add the web fetch tool (`web_fetch_20260209`) next to web search (`web_search_20260209`) in your Claude API `tools` array. A search snippet can't fully capture long-form content, and specifications, documentation pages, and articles all fall in that category. Web fetch pulls the complete page, which gives Claude the full text and lets it cite specific passages.

Search still does the discovery work. Claude uses the snippets to decide which results are relevant, then fetches only those pages.